Claude Code GitLab CI/CD, currently in beta, can turn a GitLab issue into a merge request (MR). A developer posts a comment on the issue that mentions `@claude`:

```text
@claude implement this feature based on the issue description
```

Claude analyzes the issue and the codebase, writes the changes in a branch, and opens an MR for review. Mention-driven triggers are an optional part of setup: a project webhook for "Comments (notes)" feeds an event listener, which calls the pipeline trigger API when a comment contains `@claude`.